A Python Agent SDK application can change permissions from code in six ways. It can add, replace or remove permission rules (`"addRules"`, `"replaceRules"`, `"removeRules"`), set the permission mode (`"setMode"`), and add or remove directories (`"addDirectories"`, `"removeDirectories"`). Each of these strings is a value of the `type` field on the `PermissionUpdate` dataclass. That field has no default, so every `PermissionUpdate` must state which operation it represents.

```python
type: Literal[
    "addRules",
    "replaceRules",
    "removeRules",
    "setMode",
    "addDirectories",
    "removeDirectories",
]
```